A product engineer at a language-learning company has one specialist agent that takes over the conversation completely, and her plan says it should stay that way. When the specialist finishes and a learner asks a follow-up, the main agent behaves as if nothing had happened.

Step 4 of the skill in Anthropic's single-agent-loop-kit repository is mainly about calling a subagent as a tool, but it also covers this case. A row whose verdict is `keep` means a full handoff, and the skill says to leave that subagent alone.

The step asks for one thing: make sure that when control comes back, the main agent is told what happened. That way the rest of the conversation has that context. Her work is therefore on the return to the main agent, not on the specialist itself.